A film-festival submissions platform has grown untidily: two Helm installs in one cluster, a stopped test install, and a Docker Compose deployment with an added host, all on one Claude Enterprise MCP tunnel. After a setup token is revoked, the developer prints a fingerprint from the busiest install only.

The certificate authority (CA) check covers every install of the tunnel. Stopped installs count, and so do installs that share a cluster or a host.

* On Helm, the developer uses each install's own name and cluster context.
* On Docker Compose, the developer uses each install's own deployment directory.
* An added host uses the CA of its first host.

An Owner then compares the full set with **Certificates** on the tunnel's page, because revoking the token doesn't remove a CA that it added.